**`error.type` on `anthropic.compaction`**

On the Claude API's `anthropic.compaction` OpenTelemetry span, `error.type` is a `string` attribute that reports a request failure during context compaction. Its value is the error type of the API request, and it is set if that request failed while the compaction was under way. The attribute is limited to spans for Messages API requests. Compaction spans from Managed Agents sessions do not carry it.